Mei is building a Windows bot that sits in video sessions and works with the sound. She is unsure when to switch the sound on: as part of the request to enter, or later. The Zoom Video SDK Windows samples use the second approach, which the Zoom plugin's samples reference states as "Connect audio in callback, not during join". The pattern has two parts:

```cpp
context.audioOption.connect = false;  // Join config

void onSessionJoin() override {
    sdk->getAudioHelper()->startAudio();  // Connect here
}
```

In the join configuration, `audioOption.connect` is set to `false`, so joining does not connect audio. The connection is made inside the `onSessionJoin()` override, where `sdk->getAudioHelper()->startAudio()` is called. Mei sets the flag in her join config and moves the audio call into that callback.